Every approved workflow gives a company's knowledge graph something to learn from, in Prophecy's description, and the graph itself is grown from the catalogs the company has. Prophecy presents this capability to data teams and IT as one part of Prophecy DataGPT, the plugin it built for governed data work in Claude.